**Project skills and personal skills in the Claude Agent SDK**

Project skills and personal skills are the two most common discovery levels, meaning the locations where a skill (a directory holding a `SKILL.md` file) is saved so that the Claude Agent SDK can find it. Project skills go in `.claude/skills/` and are available only in the current project. Personal skills go in `~/.claude/skills/` and are available across all your projects.